"Structured outputs" is an umbrella term on Claude Platform, covering two features that help code parse what Claude produces. One of them, JSON outputs, is set with `output_config.format` and determines the format of Claude's response. The other, strict tool use, is switched on with `strict: true` and guarantees schema validation on tool names and inputs. Pick the second one when an application breaks on invalid tool inputs.